`requiresUserInteraction` marks an MCP tool that prompts you directly in Claude Code's auto mode, the permission mode where a classifier model normally reviews actions for you. The prompt appears even when one of your allow rules matches the tool. Two other cases behave the same way: connector tools that your organization set to `ask`, in sessions where that setting reaches Claude Code, and reads from a network path. A matching allow rule doesn't remove the prompt for any of the three.